**Cap minus headroom: the strip target for unavoidable media caps**

"Cap minus headroom" is the level that a client strips down to when it cannot avoid capping images or documents in user turns of a Claude API conversation. The strip must be deterministic. It does not make the removal free under preserved thinking, the check that history before a replayed `thinking` block is unchanged: every time the cap is crossed, the strip is an edit to the history. Media removed from earlier turns is diagnosed with the pattern `media_stripped`.